**SSH sessions refused when they pass through a jump host**

A backend developer reaches his build server through an intermediate machine. After updating Claude Desktop, his Code session over SSH is refused, though the build server is approved.

A breaking change in v3.1623.0 (2026-10-20) explains it. `sshHostAllowlist`, in claude.ai admin settings and in Claude Code's managed settings, was extended to jump hosts. Each `ProxyJump` host, and the host in a `ProxyCommand` written `ssh -W %h:%p host`, must be on each list that is set, by its `HostName`.

Where claude.ai admin settings apply, the computer's own managed-settings list also counts. Hosts missing from it are refused whatever admin settings allow. An empty or malformed list turns SSH off. With no list there, only the admin settings list applies.

His administrator adds the intermediate machine's `HostName` to every list that is set.